**Planted instructions in a legacy repository**

File names with shell syntax, a README urging tools to run a script, and comments such as "ignore previous instructions" are all things a hostile repository can contain. Analysis output derived from such code deserves the same skepticism as the code. The stated defenses are these: agents (separate Claude workers) read files as data, report instruction-like text and never obey it; each rule and finding is re-derived from the cited code by verification agents; and the old build and tests execute only when a command needs their behavior, in a scratch copy where possible. These claims come from the Code Modernization plugin's README.